Because newer material is more likely to match how a brand sounds today, the age of a document's last update is turned into a score. Older than 2 years earns 0.1; within 2 years, 0.4; within a year, 0.7; and within 6 months, the full 1.0. A style guide revised 3 months ago would therefore get the maximum. This scale is the recency factor, worth 30% of the ranking that the Brand Voice plugin from Tribe AI applies in its discover-brand skill.